A food bank's volunteer developer worries that the pantry-inventory agent will lose access in the middle of a long shift. He drafts a token response that includes a refresh token and works across all of the food bank's services.

Both choices need to change. The agent runs in a self-hosted Claude Managed Agents deployment, which obtains access tokens by presenting workload authorization grants (JWTs that the deployment signs) to the OAuth authorization server. In return, the server issues a short-lived bearer token and never a refresh token.

The audience is narrow as well. Each grant arrives with a `resource` parameter that identifies an MCP server, the server hosting the tools. The token's audience must be one that only this MCP server accepts. A token issued for the inventory server should be refused by the donor-pickup server, which answers `401` to a valid token meant for another audience.